A description of the measuring instrument and a yardstick, rather than evidence about any particular design panel: that is how the Binder Gauntlet back-tests page (`backtests.md`) asks readers to treat its results. No design session took part in producing them. The screen test and the developability reference panel were each computed with open tools on PD-L1, the public sample target of the skill in the anthropics/life-sciences repository.